**Q: I came across a file called form-completion-assistant.md in Anthropic's knowledge-work-plugins repo. What is it?**

It is the Form Completion Assistant with Co-Browsing, a use-case guide that belongs to the partner-built Zoom plugin in the anthropics/knowledge-work-plugins GitHub repository. You will find it under `partner-built/zoom-plugin/skills/general/use-cases`. The Zoom plugin is a Claude plugin for planning, building and debugging Zoom integrations, and this guide covers one scenario within that work. It shows how to guide customers through complex forms in real time, using visual assistance and privacy-protected co-browsing. Co-browsing here means that a support agent joins the customer's web session through the Zoom Cobrowse SDK and can highlight fields, while inputs marked as sensitive are hidden from the agent. Its quick start uses a loan application page as the example.